An inventor named Rashid holds several patents and wants to send an improvement to Anthropic's claude-tag-plugins repository. His concern is whether doing so opens his entire portfolio to everyone.

Section 3 of the project's Individual Contributor License Agreement (CLA) v2.2 limits the grant. The patent license applies only to claims licensable by him that are necessarily infringed by his Contribution alone, or by its combination with the Work to which it was submitted. "Work" means the products Anthropic owns or manages. Claims outside that description are not licensed.

For the claims it does reach, the license goes to Anthropic and to recipients of software Anthropic distributes. It is perpetual, worldwide, non-exclusive, no-charge, royalty-free, and irrevocable except as Section 3 itself states. It permits them to make, have made, use, offer to sell, sell, import, and otherwise transfer the Work.